Three hundred requests per minute is the shared allowance for every `GET` request and every validation request in the Claude Plugins API, which Claude Enterprise organizations use. Usage counts against the organization where the key was created, and a key that lacks an organization of its own counts against the parent organization. A job that reads the shares of many Plugins draws on this same pool each time it calls `GET /v1/organizations/plugins/{plugin_id}/shares`, the List Plugin Shares endpoint.